**How do I look at just one thread of a Managed Agents session?**

*I have a session running through Claude Managed Agents and I only care about one of its threads. Is there an API call that fetches a single thread?*

Yes. The Claude API has a beta endpoint called Get Session Thread for exactly this. A thread is a line of execution inside a session, and you fetch one by naming both the session and the thread in the URL:

```
GET /v1/sessions/{session_id}/threads/{thread_id}
```

The method is `GET`, and the path nests the thread under the session that owns it. Managed Agents is a beta feature, and the documented calls send `anthropic-beta: managed-agents-2026-04-01`. What comes back is a `BetaManagedAgentsSessionThread` object describing that one thread.